A developer whose bot joins Zoom meetings outside its own account has to authorize it starting March 2, 2026, and needs to pick a token for the job. For bots, the recommendation in the Meeting SDK Linux reference of the partner-built Zoom plugin for Claude (found in anthropics/knowledge-work-plugins) goes to the App Privilege Token, abbreviated there as OBF. That reference also lists ZAK and On Behalf tokens, but attaches its bot recommendation only to the App Privilege Token.